**Is there somewhere in the Console that confirms my EFS workspace stores its cases and transcripts in our own bucket?**

Yes, on the Workspaces page. For a workspace using Enterprise Frontier Safeguards (EFS, in beta) on Claude Models on Google Cloud (Anthropic managed), do this in the Claude Console:

1. Go to https://platform.claude.com/settings/workspaces.
2. Select the EFS workspace.
3. Under **Data retention**, find **Cases, transcripts** and check that it shows your bucket.

This should be the bucket you picked under **Safety Case and Transcript storage** during setup. Run this check in addition to watching the bucket, since objects from test requests are Sealed Safety Data and don't show that Transcripts or Safety Cases arrive. Complete it before you send real traffic.